**Q: Console or API for connecting a customer's EFS bucket? And what if the Console seems to be missing an option?**

Either works for Enterprise Frontier Safeguards (EFS) on Claude Platform. In the Claude Console, open the Data retention page with **Organization** selected at the top, then follow **Connect storage** under **Storage destinations**. With the Admin API, call `POST /v1/organizations/external_storage`. One case decides the choice for you: if the Console dialog box doesn't show the checkbox **Use this storage destination exclusively for one of your customers**, cancel the dialog and register the bucket with the Admin API, setting `user_profile_id`. Don't continue without the customer's user profile. It can't be added later, and without it other customers' data can end up in the bucket.